**We use Anthropic's Entra app with the Claude Office add-in, and I'd like different people to have different model lists and disabled features. Those aren't among the extension attributes, so where do they go?**

Put them in a bootstrap endpoint response. Anthropic's app supports only eight per-user extension attributes, and anything else that varies per user is delivered by a bootstrap endpoint that you host. That includes `azure_api_key`, `disabled_features`, `available_models`, `inference_headers`, `gateway_api_format` and the `otlp_*` telemetry keys.

The address of the endpoint, `bootstrap_url`, goes in the manifest as one value for everyone. The endpoint tells users apart by the Entra token that it validates. The `claude-for-msft-365-install` plugin has a `/claude-for-msft-365-install:bootstrap` command for this setup.